Diego, a mobile developer on call this week, dreads a phone that buzzes at every small step of an investigation and updates scattered across Slack.

The claude-tag-oncall plugin for @Claude Tag keeps work in one thread: the one Claude was asked in or, in a monitoring channel (a team's standing channel for alerts), the thread of the alert or of the message that reported it. One status message is edited in place as steps complete. New replies are reserved for major developments, findings, questions and blockers, with at most an hourly heartbeat while work continues. Everything else is a silent status edit.

There is one exception. If a person asked for sitreps (situation reports) on a cadence, a scheduled run with nothing new posts a one-line "no change since Sitrep N", so the promised update still arrives.